**`inferenceBedrockSsoStartUrl`**

`inferenceBedrockSsoStartUrl`, shown as **AWS SSO start URL**, turns on in-app AWS sign-in in Claude Desktop on 3P (Claude Desktop configured for third-party inference), so the AWS CLI is not needed. It is a string, available since version 1.6259.0. The key is set together with three companions: `inferenceBedrockSsoRegion`, `inferenceBedrockSsoAccountId` and `inferenceBedrockSsoRoleName`. The Bedrock Mantle provider ignores it, along with every other `inferenceBedrockSso*` key, because Mantle supports only a bearer token.